**MCP servers, custom tool handlers and setting sources in the Claude Agent SDK**

Three mechanisms extend a Claude Agent SDK agent past the built-in tools it shares with Claude Code. MCP servers connect external services such as databases, browsers and APIs. Custom tool handlers define tools of your own. Setting sources load project skills, which give the agent reusable workflows. Each of these adds to the built-in set, which includes tools such as `Read`, `Bash` and `WebSearch`.